# Questions and answers: participant rights in the clinical-trial-protocol skill

These answers describe the protocol text that the clinical-trial-protocol skill in Anthropic's anthropics/life-sciences repository generates for consent and privacy.

**What must a participant be told when consenting?**
The skill draws its key elements from 21 CFR 50.25. They are the purpose, duration, procedures and experimental nature of the research; its risks and discomforts, benefits and alternatives; confidentiality; compensation if applicable; voluntary participation; withdrawal rights; and contact information.

**Which rules govern the consent process?**
Four are cited: 21 CFR Part 50, ICH-GCP E6(R2), the requirements of the institutional review board, and HIPAA Authorization for US studies.

**What does a US participant authorize?**
By signing the HIPAA Authorization, the participant allows Protected Health Information (PHI) to be used for research and disclosed to the sponsor, to regulatory authorities and for safety reporting. The document states which types of PHI are involved, who may use or disclose them, and for what purpose.

**Can that authorization end?**
It must specify an expiration or state that it has none, and it must set out the right to revoke.

**What rights apply with EU participants or sites?**
Under the General Data Protection Regulation (GDPR), participants can access their data and have rights to rectification, erasure, data portability and restriction of processing. Processing rests on consent and on legal obligations. A Data Processing Agreement binds sponsor and sites, and a Data Protection Officer is appointed if required.

**How long are data kept under the GDPR provisions?**
The protocol must specify a period. The skill gives the ICH-GCP minimum as 2 years after last approval, or longer where regulations require it.